On Monday morning, a graduate student named Mei opens Claude Code and types the command she uses to tidy her bibliography. It no longer works. She had written it as a personal skill, a folder containing a `SKILL.md` instruction file, which she created in `~/.claude/skills/`. The folder is gone, along with two others, and she is about to rewrite all three from memory.

Before rewriting anything, she should look in `~/.claude/skills/.trash/`. That is the place to check when skill folders created in `~/.claude/skills/` have disappeared:

```bash
ls ~/.claude/skills/.trash/
```

If her skills are inside a timestamped folder there, she can restore each one by moving its folder back into `~/.claude/skills/`. She needs to do this before Claude Code deletes the trashed folder.